**Q: Claude Desktop on 3P shows our inference provider's name in the sidebar. How do we show our company's name there?**

Set the string key `deploymentDisplayName`, available since version 1.24012.0. It is the name users see for your organization, for example in the sidebar and in announcements. When it is unset, the app shows the inference provider's name, or no name. With the Admin Console, the display name is set automatically.

For extra detail such as a team or department, add `deploymentDisplaySubtitle`, an optional string key that also arrived in version 1.24012.0. Its text appears after the display name in the account-menu header. The subtitle key is not available in the Admin Console.